**Voice, local languages, photos: were any of these on Rising Academies' roadmap?**

All three were described as future innovations in Anthropic's case study on Rising Academies, maker of the Claude-based tools Rori (a student math tutor) and Tari (teacher support). Voice interfaces were meant to eliminate reading constraints. Support for indigenous languages and visual classroom analysis, meaning uploading photos of classroom activity, were intended to bring expert teaching guidance to remote areas. Product Manager Owen Henkel gave an example of the language plans: "The teacher could speak in their native language but receive answers in English."